**Questions and answers on measurement in Shopify Sales & CRO Skills - Automations.app**

*How broad is the plugin?*
Shopify Sales & CRO Skills - Automations.app, a plugin for Claude, contains ten skills. Its marketplace listing names their subjects as Shopify Markets, conversion rate optimization (CRO), product pages, cart and checkout funnels, coupon profitability, gamified and exit-intent popups, signup forms, and email marketing.

*What do its tests measure?*
The plugin plans A/B tests, which are comparisons between two versions, that measure sales and profit.

*Which skill sets up an experiment?*
That is the role of `shopify-cro-experiments`. Its starting point is a concrete observation from a Shopify storefront URL that the user supplies, and its result is a measurable CRO experiment. Product pages, collections, offers, signup and cart recovery are among the areas where it applies.

*Are signup forms measured too?*
Yes. Measuring signup quality is one use of `shopify-embedded-forms`, alongside form placement, field reduction, opt-in copy and accessibility. The skill can improve an existing embedded signup form or draft one, and the form is tied to a verified Shopify storefront page.

*Does the plugin draft anything for lapsed or departing shoppers?*
It drafts abandoned-cart automations and win-back automations.

*Will its output promote any service?*
It may. The listing states that results may recommend a free signup for Poptin's own service or mention that company's paid plans.